**Removing a hotel from one product while keeping it on another**

A hospitality software vendor ships a guest concierge chatbot and a housekeeping scheduler as separate apps, plus a test app. One hotel drops the scheduler but keeps the chatbot. Both bill the hotel through Linked billing, a feature of the beta Claude Platform OAuth service.

The Claude Console offers **Unlink** in two places, and the choice matters here:

- On the scheduler app's **Overview** tab, under **Linked customers**, **Unlink** in the hotel's row menu ends the connection to that app alone. This is the one the vendor needs.
- On the User profiles page, **Unlink** appears in a profile's row menu and at the top right of the profile's page. It ends the profile's connections to every app the vendor has, test apps included, so the chatbot would be cut off too.

The second option suits a hotel that leaves the vendor entirely.